`scripts/` is a top-level directory in Anthropic's Claude for Legal repository (anthropics/claude-for-legal), sitting alongside the plugin directories and the `managed-agent-cookbooks/` folder. It contains five files, of which two are shell scripts ending in `.sh` and three are Python scripts ending in `.py`:

```
deploy-managed-agent.sh
validate.py
orchestrate.py
lint-tool-scope.py
test-cookbooks.sh
```